**Local plugins only: `type: "local"` in the Claude Agent SDK**

`"local"` is the sole plugin type that the Claude Agent SDK accepts, and it means the plugin is read from a directory on the file system. This has a consequence for Claude Code plugins published through a marketplace or kept in a remote repository. They have to be downloaded first. After that, the downloaded directory's path goes into the `plugins` option like any other entry.